Giving Claude a budget for a task is possible on Claude Platform on AWS but not on Amazon Bedrock, so the two AWS routes differ on this point. It also works on Microsoft Foundry, Vertex AI and the Claude API. On all four supported platforms the feature, named task budgets, has beta status and requires the header value `task-budgets-2026-03-13`.